**Q: Which CAD programs does the Claude for Manufacturing plugin actually talk to, and is it hard-wired to one vendor?**

It reaches one CAD backend today, and that backend is Fusion. The plugin, found in the `anthropics/claude-plugins-official` repository, states this in its CAD adapter reference, `cad-adapter.md`, under the `design-space-explore` skill.

The design is meant to avoid hard-wiring. The adapter defines a surface of operations, such as reading parameters, applying a parameter set or creating a sketch, and skills downstream are built against that surface instead of Fusion's own command set. Nothing downstream should have to know that Fusion is behind it. The stated aim is that a second CAD connector "drops in later as an implementation rather than a rewrite."